A benchmark harness for a subtitle-editing service loops over candidate models, giving each the same uploaded style package, and the developer wants a list of newer model IDs that will work with it.

The package is a skill, a reusable bundle of domain expertise in Claude Managed Agents (beta, header `managed-agents-2026-04-01`). The Claude 5-generation models supported for skills are:

- Fable: `claude-fable-5-2`, `claude-fable-5-1`, `claude-fable-5`
- Mythos: `claude-mythos-5-2`, `claude-mythos-5-1`, `claude-mythos-5`
- Opus: `claude-opus-5-6`, `claude-opus-5-5`, `claude-opus-5`
- Sonnet: `claude-sonnet-5-6`, `claude-sonnet-5-5`, `claude-sonnet-5`
- Haiku: `claude-haiku-5-5`

`claude-mythos-preview` is supported too. To test a candidate in Python, the harness passes its ID as `model` to `client.beta.agents.create` and keeps the same `skills` array for each agent, so only the model changes between runs.